`event.partial_json` holds the text of one tool input fragment when you iterate over a stream opened with `client.messages.stream(...)` in the Claude API Python SDK. Such fragments come in events whose `event.type` is `"input_json"`. Fine-grained tool streaming (unbuffered, unvalidated tool input) uses the same Streaming messages events as standard tool use, and joining the fragments gives the full input, which may not be valid JSON.

```python
for event in stream:
    if event.type == "input_json":
        print(event.partial_json, end="", flush=True)
```